A security engineer at a game studio learns that Claude can launch its helper program from two places on a Mac, and he needs to know whether his existing allow rule covers both.

It depends on how the rule matches. Claude Desktop on third-party (3P) runs chats, tasks, and Code sessions through a signed binary called the agent helper. On macOS, a Code session can start that helper from a copy in `~/Library/Application Support/Claude-3p/claude-code-fixed/`. The copy carries the same Team ID, `Q6L2SF6YDW`, and the same Signing ID, `com.anthropic.claude-code`, as the helper. A rule by signing identity therefore covers the copy with no extra work.

If his rule matches by path, he should allow the whole `claude-code-fixed` folder. The copy sits in a subfolder named `a` or `b`. Signing identity remains the recommended match because it survives version updates.